A flat 60-second stale-poll threshold is wrong for the orchestrator in Claude Code self-hosted environments (public beta, Team and Enterprise plans). The poll loop of this autoscaling process waits while hooks execute, so the threshold should be `--hook-timeout` plus a margin, which comes to around 90 seconds with default settings. A low poll age also doesn't prove health, because failed attempts reset it too; check `claude_code_self_hosted_orchestrator_connected` alongside it. The metric in question is `claude_code_self_hosted_orchestrator_last_poll_age_seconds`, unlike the runner's `claude_code_self_hosted_runner_last_poll_age_seconds`, which measures time since the last successful poll.